# Effort, auto mode and cloud review in Claude Code 2.1.111

An effort level in Claude Code is the setting that trades speed against intelligence, and `/effort` is the command that tunes it. Version 2.1.111, released on April 16, 2026, added a level named `xhigh` for Claude Opus 4.7. It sat above `high` and below `max`, and it could be chosen in three places: the `/effort` command, the `--effort` flag and the model picker. The level was specific to Opus 4.7 in that release, and other models fell back to `high`.

The same version changed how `/effort` behaved when typed alone. Called without arguments, it opened an interactive slider, where the arrow keys moved between levels and Enter confirmed the choice:

```
/effort
```

Auto mode also changed on April 16, 2026. It became available to Max subscribers when they were using Opus 4.7, and it no longer required the `--enable-auto-mode` flag.

The release also introduced `/ultrareview`, a command for comprehensive code review. The review ran in the cloud and used parallel multi-agent analysis and critique. Its target depended on the argument. With no arguments it reviewed the current branch, and with a pull request number it fetched that GitHub PR and reviewed it:

```
/ultrareview
/ultrareview <PR#>
```

Two of these four changes were tied to a model. Both `xhigh` and auto mode for Max subscribers named Opus 4.7 as their condition.